To keep an agent away from the keyboard on a museum's exhibit computer, a technician disabled the three keyboard tools and dropped the approval step. She assumes that the agent can now only point and click.

That assumption fails with the beta computer toolset of the Anthropic TypeScript SDK (`computer_toolset_20260801`). Turning off `type`, `key` and `hold_key` does not stop key presses. The `text` of a click, scroll or drag still reaches the driver, and it can press any key. She should keep `confirm`, the callback asked before each call, and have it ask about those calls too:

```ts
const pressesKeys = 'text' in ctx.input && !!ctx.input.text;
```

`ctx` is the `BetaComputerConfirmContext` that `confirm` receives. When `pressesKeys` is true, the callback shows a person the tool and its input, with invisible characters escaped, and returns `true` only on approval.